The Zoom Meeting SDK for Linux can capture both raw audio and raw video from a meeting, according to the `meeting-sdk/linux` skill of the partner-built Zoom plugin in the anthropics/knowledge-work-plugins repository. Audio arrives as PCM at 32kHz, and it can be captured either mixed or per user. Video frames arrive as YUV420 in contiguous planar format.